**Wait, is `display_name` just another spelling of the `name` field for a custom Claude Skill? I've been applying one set of rules to both.**

They are two separate values. The `name` lives in the YAML frontmatter of `SKILL.md`, the file at the top of a Skill bundle, and it is tightly constrained: 64 characters at most, only lowercase letters, numbers and hyphens, no XML tags, and neither of the reserved words `anthropic` or `claude`. Something like `invoice-checker` qualifies.

`display_name` is optional when you create the Skill on the Claude API. An explicit value can run to 255 characters, and it doesn't have to be unique within the workspace. Omit it and the API derives it from `name`.